**The user `id` in an eDiscovery flow**

The `id` on a List organization users record is a `user_...` identifier, such as `user_01WxYzAbCdEfGhJkMnPqRsTu`, and it drives a typical eDiscovery flow in the Claude Compliance API. The flow lists users for one or more organizations, filters them against your own external records, and passes the remaining IDs to chat and project queries. These IDs are also accepted by `actor_ids[]` on the Activity Feed and by `user_ids[]` on chat and message retrieval and on the remote session list.